Every internal service at an airline-catering firm signs its JWTs with a shared secret, and the verification helper accepts whichever algorithm a token declares. A developer plans to reuse it for customers' Claude agents.

The helper breaks the signature rules for workload authorization grants in Claude Managed Agents (beta, by request). A grant is the JWT Anthropic sends to the token endpoint, and its decoded header looks like this:

```json
{
  "alg": "ES256",
  "typ": "oauth-wag+jwt",
  "kid": "key-..."
}
```

The authorization server verifies the signature with the issuer's key that `kid` identifies. The grant's `alg` has to equal the `alg` of that key, which is currently `ES256`. A grant declaring `none` or an HMAC algorithm must never be accepted, so the shared-secret path has to be closed for these requests.